**I keep seeing "Meta Ads by OG" mentioned. Is that a way to run my Facebook ads without leaving Claude?**

Yes, that is what its listing describes. Meta Ads by OG: Facebook & Instagram Ads is a plugin listed in the Claude marketplace on claude.com. You connect your Meta ad account through it, and you can then run both Facebook Ads and Instagram ads from Claude. The listing opens with the instruction "Connect your Meta ad account and run Facebook Ads and Instagram ads from Claude," and the page offers an "Add to Claude" button. The plugin covers Instagram as well as Facebook, as its full name indicates, and both are run through the Meta ad account that you connect.